For an internal wiki page, a developer at a construction-estimating software company is summarizing how long Claude traffic is kept and which controls exist. The product calls Claude on Amazon Bedrock with Anthropic's enterprise safeguards, and the draft so far paraphrases Anthropic's guide line by line.

That draft could be wrong for this deployment. Enterprise Frontier Safeguards (EFS) on Bedrock is in beta, and while the beta lasts, data retention and some controls on Bedrock can differ from what Anthropic's EFS guide describes. AWS is the one to ask for details.

The developer should send AWS the list of controls and retention statements and publish what comes back. For storage, keys, and Safety Cases, the wiki can link to AWS's setup guide at https://docs.aws.amazon.com/bedrock/latest/userguide/anthropic-efs-enterprise-data-controls.html, since the other pages of Anthropic's guide describe the Claude Console.